**When Claude Code skips the Enterprise Admin Console connection**

A missing **Helper script** on the developer's computer is enough to make Claude Code in the terminal leave the organization's Enterprise Admin Console connection unused. So is a `broker` sign-in flow on the gateway or Amazon Bedrock proxy, if browser sign-in hasn't been allowed. Both are examples of a gateway or base URL that Claude Code can't use, and other causes are possible. To learn which setting is responsible, run `/status` in Claude Code.